**My Word-document Agent Skill must both generate new files and change existing ones. How does Anthropic's example handle the two jobs?**

It gives each task a heading of its own in `SKILL.md`, the Skill's main file, and the two take different approaches:

```markdown
# DOCX Processing

## Creating documents

Use docx-js for new documents. See [DOCX-JS.md](DOCX-JS.md).

## Editing documents

For simple edits, modify the XML directly.

**For tracked changes**: See [REDLINING.md](REDLINING.md)
**For OOXML details**: See [OOXML.md](OOXML.md)
```

New documents are built with docx-js, and the details live in the linked `DOCX-JS.md`. For editing, the simple case is one inline sentence: change the XML directly. Advanced editing needs, namely tracked changes and OOXML details, sit in separate files that Claude reads only when the user needs them.